**Anatomy of a batch result object, layer by layer**

Reading the output of Claude's Message Batches API in TypeScript (`@anthropic-ai/sdk`) is a matter of knowing how deep each piece of information sits. A message batch is a set of Messages API requests processed asynchronously, and each result describes one of those requests.

The outer layer has two parts. `result.custom_id` repeats the identifier that the request was given at creation. `result.result` holds the outcome.

One layer down, `result.result.type` takes one of four values: `"succeeded"`, `"errored"`, `"canceled"` or `"expired"`. This field concerns a single request. It is separate from `processing_status`, which sits on the batch object and speaks for the entire batch, with values such as `"ended"` or `"canceling"`.

Below the type, the path forks. A success carries a message whose content blocks are at `result.result.message.content`, and the blocks of type `"text"` hold the words in `block.text`. A failure of type `"errored"` carries the API error behind two `error` keys, at `result.result.error.error`. The `type` of that inner object tells a validation error (`"invalid_request_error"`) from a server error.

With `client` as an `Anthropic` instance and `messageBatch` as an ended batch, both branches look like this:

```typescript
for await (const result of await client.messages.batches.results(
  messageBatch.id,
)) {
  if (result.result.type === "succeeded") {
    for (const block of result.result.message.content) {
      if (block.type === "text") console.log(block.text);
    }
  } else if (result.result.type === "errored") {
    const apiError = result.result.error.error;
    const isValidation = apiError.type === "invalid_request_error";
    console.log(result.custom_id, isValidation ? "validation" : "server");
  }
}
```

A complete reader adds branches for `"canceled"` and `"expired"`.